An auctioneer streams livestock sales through a custom web page. Bidders need a button to step out on their own, and he needs one that closes the sale for everybody.

One web Zoom Video SDK call serves both buttons: `await client.leave(end)`. Passing `true` ends the session for all participants, which only the host can do. The Session Join Pattern example in the Zoom plugin, a partner-built Claude plugin in Anthropic's knowledge-work-plugins repository, defaults `end` to `false`, so a plain call just leaves. Afterwards it runs a cleanup that sets the stream to null, with a note to remove event listeners and clear the UI.

```javascript
async function leaveSession(end = false) {
  try {
    await client.leave(end);
    cleanup();
  } catch (error) {
    console.error('Leave error:', error);
  }
}

function cleanup() {
  stream = null;
  // Remove event listeners, clear UI, etc.
}
```

Bidders' buttons call `leaveSession()`, and the auctioneer, as host, calls `leaveSession(true)`.